**`final` marks the end of a message in Claude Code MessageDisplay hooks**

`final` is the field a Claude Code MessageDisplay hook should check to learn that an assistant message has ended; it is `true` on the message's last batch. The text field `delta` is no substitute for it. In interactive runs, a message that ends on a newline produces a last batch whose `delta` is empty, so the presence of text says nothing reliable about whether the message is over.